**Q: I don't have a cloud account, so I figured `host.sh` is the normal way to run an Agent Battle event from my machine. Is that fine for the real thing?**

It isn't the normal way; it is the fallback. In Agent Battle (anthropics/cwc-workshops), `host.sh` is hosting option D, for hosts with no cloud account at all. The script runs the event server on the current machine behind a cloudflared quick-tunnel.

That setup works, but the URL changes if the tunnel ever dies, and the event server README calls this the failure mode the whole architecture exists to avoid. Use `host.sh` for practice or as a day-of emergency fallback. Fly.io, with its stable URL, is the recommended host.